Would the people who review and depend on a codebase merge a change using nothing but its recorded evidence? That question is a good way to judge whether a modernization's "certificate," the conditions each change has to satisfy, is strong enough. When reviewers recognize their own standard in those conditions, the promotion policy that governs the depth of human review can be made lighter. This test comes from Anthropic's September 2026 article "How to prepare for AI-driven code modernization projects."